"Can we spend next sprint making the workout parser smarter?" asks the product lead of a fitness app. The parser uses the Claude API to turn notes like "3x10 squats, felt heavy" into structured logs, and it already passes 97% of its eval.

The plan she describes is a hillclimb: repeated rounds of changing a prompt or configuration and measuring each change against an eval. When the baseline already scores about 95% or more, the eval cannot separate systems at the top, and a hillclimb will mostly move cost or latency.

That work is still useful, since a cheaper or faster parser has value. The developer should set the expectation before the first round, telling the lead in advance that on this eval the likely gains are in cost and response time, with little visible change in the quality score.